Drivers using a car-wash loyalty app won't wait minutes for a reply from Claude, so the developer wrapped calls in a separate thread and cancels it by hand. The Anthropic Java SDK has timeouts built in, expressed as `java.time.Duration` values, and they can be set at two levels.

To cover all method calls, configure the client:

```java
AnthropicClient client = AnthropicOkHttpClient.builder()
    .fromEnv()
    .timeout(Duration.ofSeconds(30))
    .build();
```

To limit one call only, pass `com.anthropic.core.RequestOptions` after the request's `params`:

```java
Message message = client.messages().create(params,
    RequestOptions.builder().timeout(Duration.ofSeconds(30)).build());
```

The client setting suits an app where every call needs the same bound, and the per-request form suits a single screen with its own needs. Without either, non-streaming requests time out after 10 minutes. A whole-request timeout like this one also ends any stream that runs longer than the duration.